**The `--add-dir` flag in Claude Code**

`--add-dir` is a launch flag for Claude Code that grants access to another directory at runtime, with no settings file to edit. Pass it a path when you start the session:

```bash
claude --add-dir ../shared
```

Run from `packages/api/`, this command lets Claude read and edit files in the sibling `shared` package. Claude Code also has an `/add-dir` command, which adds a directory as well.